Agent Battle, Anthropic's Minecraft workshop on Claude Managed Agents, links a cloud agent to a local bot with an outbound connection. The Minecraft bot on the participant's computer connects out to the event server, and the agent running in Anthropic's cloud reaches the bot through that same connection. As a result, the README states, nothing on the participant's machine is exposed to the internet and no tunnels are created.